**I'm writing a small Go function that takes a Claude model name and returns the thinking config. What rule should the branch follow?**

Branch on model generation. Fable / Mythos 5/5.1/5.2, Opus 4.6+ and Sonnet 4.6+ take adaptive thinking, where Claude chooses how much to reason. In the Anthropic Go SDK that is the `OfAdaptive` variant of the thinking union:

```go
adaptive := anthropic.ThinkingConfigAdaptiveParam{Display: anthropic.ThinkingConfigAdaptiveDisplaySummarized}
thinking := anthropic.ThinkingConfigParamUnion{OfAdaptive: &adaptive}
```

Models older than those take a token budget instead:

```go
thinking := anthropic.ThinkingConfigParamOfEnabled(2048)
```

Validate the budget in that second branch: it can't be under 1024, and it has to be strictly smaller than the request's `MaxTokens`. With `MaxTokens: 16000`, a budget of 2048 passes both checks.